**Q: We already have an Admin API key for our Claude organization, so I assume that's enough to manage federation issuers and federation rules?**

It isn't. The federation issuer and federation rule endpoints in the Claude API's beta reference do not accept Admin API keys. These endpoints, used to manage workload identity federation (WIF), require an OAuth access token with the `org:admin` scope. The requirement covers the endpoints under both paths:

```
/v1/organizations/federation_issuers
/v1/organizations/federation_rules
```

It applies to read-only calls such as listing and retrieving, just as it does to creating, updating and archiving. You can obtain the token by running `ant auth login --scope org:admin` or through a WIF rule.